**Decision guide: which page answers your question in the Claude for Government organization admin portal**

An organization owner in Claude for Government can look at people, capacity, usage and funding from several pages. The right one depends on the question.

- **How much has one person used?** Choose **Users**. You can find the individual there, check their usage, and change their role or seat tier (the tier controls which models they can use and how much).
- **How many seats do we have, and how many are taken?** Choose **Seats**, which counts the seats of each tier and the number currently in use.
- **How is usage trending across the whole organization?** Choose **Analytics** for requests, tokens and top users over time.
- **Which account pays for this, and is spending capped?** Choose **Billing**, which shows the funding billing account and any spend caps. The tab is in the navigation only when it applies to your organization.
- **How can one of our own tools call the Analytics API or the Compliance API?** Choose **Admin API keys** to create and manage the keys for those two APIs. The keys are read-only.
- **Why can't people use Claude?** Choose **Readiness**, which names each blocker and where it is resolved.
- **Is the organization new and not fully set up?** Choose the **Setup wizard** to finish the job.
- **Which products do members get?** Choose **Config**, where product settings are adjusted for everyone in the organization.

The closest calls involve usage. **Users** suits a question about a known person, **Analytics** suits a question about the organization over time, and **Admin API keys** suits the case where a tool, not a person, does the reading.